**Can I stage the rollout? I'd like to commit the egress key and certificate paths this week and enable `environment_variable` credentials on self-hosted Claude Managed Agents next week.**

No, that order stops the server from starting. `egress.gateway_enabled` is `false` by default, and while it is off, the server won't start if any other egress gateway setting is present.

Ship the settings together. `egress.gateway_enabled: true` makes the server work with the egress gateway and accept vault credentials of type `environment_variable`. Three more settings are then required:

- `egress.gateway_key_file`, the path of the key that the gateway presents to the server
- `egress.ca_cert_file`, the path of the PEM certificate of the gateway's certificate authority
- `egress.gateway_proxy_address`, the `host:port` where sandboxes reach the gateway's proxy port

Until you are ready to enable the gateway, leave all of them out.